**Q: Everyone here says "traveler" and "line." Will Claude for Manufacturing's reports use our words, or make us translate?**

They use your words. The `onboarding` skill in Claude for Manufacturing captures what the plant calls its join keys (the identifiers shared across systems) and its organizational units, such as job versus work order versus traveler, or cell versus line versus work center. The data-consolidate skill tells Claude to use the plant's words in every output, reading them from the `Vocabulary` line of the `## Plant context` block for the relevant site.

If no profile exists, the instruction is to use the canonical names, say that they are canonical rather than the plant's own, and ask once per session instead of asking again for each output.